# Splitting an `anthropic` Python SDK 1.x Upgrade Into Reviewable Commits

One workable order for a 0.x project keeps the owner's decisions visible and groups the routine edits.

1. **Python floor.** SDK 1.x runs on Python 3.10 and later. Put the new minimum version and the CI matrix update in a commit of their own, because the project's owner decides on them.

2. **Dependencies.** Confirm with `pip index versions anthropic` that a 1.x release is published, move the `anthropic` requirement to it in the existing pin style, and regenerate the lockfile. Drop `httpx-aiohttp` (`pip uninstall httpx-aiohttp`), and declare `httpx2>=2.0` if the code imports `httpx2`.

3. **HTTP layer.** The SDK moved from `httpx` to its fork `httpx2`. Either rewrite imports so that each object exchanged with the SDK, such as a custom transport, an auth flow or an event hook, comes from `httpx2`, or place `httpx2.alias_httpx()` at the top of an application entry point. Record the choice for the owner.

4. **Legacy completions.** Calls to `completions.create` that build prompts from `HUMAN_PROMPT` and `AI_PROMPT` break on 1.x. Port them to the Messages API, and state in the commit message which model the new calls use so that the owner can approve or change it.

5. **Streaming and compaction.** Replace `parse(stream=)` with `messages.stream()`. Replace `compaction_control` with server-side compaction. Retarget `isinstance` checks that test against `Stream`, since those break too.

Before merging, run `python -m compileall -q <scope>`, the project's type checker if it has one, and the tests if they run without credentials.